An aerial photographer has been booked for a shoot near a town in another country and needs somewhere close by for the chartered light aircraft to land. She knows the name of the town and has never seen a code for any airfield there. Airfield Directory, a plugin in the Claude marketplace, accepts that kind of starting point. According to its listing, it searches more than 40,000 airfields worldwide, and a search can use an ICAO code (an airfield's identifier code), a name or a city. The photographer can begin with the city, while her pilot, who may have the code, can search by ICAO code directly. The listing adds that the plugin performs geo searches, meaning searches based on geographic location.